**Mid-conversation `role: "system"` messages under on-demand compaction**

A mid-conversation `role: "system"` message gives Claude text instructions partway through `messages`. On-demand compaction, the Claude Messages API beta enabled by the `compact-2026-09-04` header, summarizes these messages along with everything else in the summarized range. The result is a signed `compaction` block that replaces the original messages. From the point of that replacement, text instructions from the summarized system messages stop applying. An instruction that still matters has to be stated again in a new `role: "system"` message.